Holding on to queued session IDs and retrying at the next scheduled run is the right response to one particular 404 from the Claude Compliance API. A lasting failure should go to your Anthropic representative along with the `request-id` response header. This handling applies when all calls for local sessions (those on users' machines), the list call among them, answer `Local sessions are not available.`